A security consultant finished setting up Endor Labs in Claude Code under one namespace in the morning. In the afternoon she moves to different work that belongs under another namespace, and she wants to point her tools at it.

With the Endor Labs Agent Kit plugin installed, she can change the active Endor Labs namespace with a prompt. The plugin's marketplace listing shows this form:

```
switch to namespace my-company.my-project
```

Here `my-company.my-project` is an example, so she replaces it with the name of the namespace she wants to make active. The plugin's setup skill collects a user's Endor Labs namespace during onboarding, alongside installing and authenticating endorctl, the Endor Labs CLI. The switch prompt is how she changes which namespace is active. To run a security scan on her codebase, she can use the prompt "scan this project for vulnerabilities".